**Should I open an artifact link from a stranger?**

A file arriving from an unknown sender calls for caution, and an artifact made in Claude by somebody else deserves that same treatment. If you don't trust the person who sent the link or invitation, leave it unopened. Only people you trust should be the source of the shared Claude artifacts you open.